A release engineer named Tomasz noticed that a nightly summary of open pull requests had stopped arriving. Claude Tag produced the summary on a schedule, and for several nights the job had been unable to reach the GitHub repository. He wanted to know whether it was still trying.

Recurring scheduled jobs in Claude Tag, known as routines, follow a set rule here. If a recurring job can't reach its repository, it skips that run and makes another attempt at the next scheduled time. The retries have a limit: once three runs in a row have failed, and those failures span at least an hour, the job disables itself. For Tomasz's nightly job, one missed night would only be a skip, while three consecutive failed nights meet both conditions and leave the job disabled.